An MCPB bundle is a zip archive with the `.mcpb` extension that carries a local MCP server. As laid out in the build-mcpb skill of Anthropic's mcp-server-dev plugin, it holds `manifest.json` (identity, entry point, config schema and compatibility), a `server/` directory with the server code and its bundled or vendored dependencies, and `icon.png`.

```
my-server.mcpb              (zip archive)
├── manifest.json
├── server/
│   ├── index.js
│   └── node_modules/
└── icon.png
```